**How do I cap spending on a Claude Managed Agents deployment, and why might the API refuse my cap?**

Use the `budget` parameter of the beta Update Deployment endpoint (`POST /v1/deployments/{deployment_id}`). It sets a spend ceiling for future sessions, and the value you send fully replaces the previous one. Omitting it preserves the current budget. Sending null clears it, and sessions created afterwards are uncapped.

The request is rejected when the deployment agent's model has no public list price. A multiagent roster is also re-validated in full each time the deployment fires and copies the cap, and that check fails closed in the same way.